**What happens to the placeholder when body injection is off?**

*With `body` set to false on my Claude Managed Agents environment-variable credential, I figured the platform removes the placeholder from request bodies. Does it?*

It does not. An `environment_variable` vault credential appears in the sandbox as an opaque placeholder, and `injection_location` selects the request parts where the real secret replaces it. A placeholder in a disabled location is neither substituted nor stripped. The third party receives the literal placeholder string in that location.

Take this configuration:

```json
"injection_location": { "header": true, "body": false }
```

If code in the sandbox puts the placeholder in both a header and a JSON body field, the header carries the real secret and the body field carries the placeholder text. The same rule applies to headers when `header` is disabled.